During busy hours, Kofi's LLM gateway queues requests, and he wants to order the queue sensibly. His current router guesses what each Claude Code request is for by its size, which tells him little.

Gateway hint headers give him the facts directly. They are routing hints that Claude Code can attach to each request, and a gateway or router can use them to schedule, cache, or attribute it. One example is `x-claude-code-request-class`, which says what kind of request it is. The hints require Claude Code v2.1.273 or later.

The headers exclude prompt text and file contents, so Kofi can't route on what a developer typed by reading them. Every value is printable ASCII. Since his developers reach the gateway through a custom base URL, where hints are off by default, he needs `CLAUDE_CODE_GATEWAY_HINT_HEADERS=1` set for them.